**My understanding is that Anthropic claims Claude Code keeps business rules intact when it moves old code onto newer frameworks. Have I got that right?**

That matches Anthropic's claim. On its code modernization page, under the use called "systematic transformation," Anthropic says Claude Code "preserves critical business logic while modernizing to current frameworks." The company describes the goal as transforming legacy codebases systematically while maintaining business continuity. In that description the frameworks are brought up to date and the critical logic the business depends on is carried over. Systematic transformation is one of five ways Anthropic says teams use Claude Code to eliminate technical debt faster.